**My code references `GetSkillResponse`. Someone said that's the old way?**

They're right. `GetSkillResponse` and `CreateSkillResponse` belong to the `skills-2025-10-02` beta of the Claude Skills API, which had one response type per operation. Without the beta header there are four types:

- `Skill`
- `SkillVersion`
- `DeletedSkill`
- `DeletedSkillVersion`

The new names describe the resource rather than the operation that returned it. Switching is optional, because requests that still send `anthropic-beta: skills-2025-10-02` keep working and keep the beta response shapes. Move your references to the four types above when you remove the header.